Lucas is testing a recipe-writing agent and has two wishes. He wants to try a different model for a single run without altering the saved agent, and he wants the run to begin as soon as he creates it.

The Claude Managed Agents session-create body (`POST /v1/sessions`, where a session is one run) handles both through optional fields. For the trial, `agent` can take an override form:

```json
{"type":"agent_with_overrides","id":"...","model":{...}}
```

It swaps `model`, `system`, `tools`, `mcp_servers` or `skills` for that one session without versioning the agent, so no new agent version is created.

For the immediate start, `initial_events` accepts up to 50 `user.message` or `user.define_outcome` events. A session created this way is already `running`, and no separate send is needed. Without `initial_events`, the session would start `idle` and wait for its first event.